`Anthropic\Core\FileParam` builds the `file:` argument of a Claude Files API upload in the Anthropic PHP SDK (0.43.0 or later, no beta header). It offers two methods. `fromResource()` wraps an opened file, and `fromString()` wraps data already in memory, taking the file name as its second argument. Both accept `contentType`.

```php
use Anthropic\Core\FileParam;

$fromDisk = FileParam::fromResource(fopen('upload_me.txt', 'r'), contentType: 'text/plain');
$fromMemory = FileParam::fromString($content, 'name.txt', contentType: 'text/plain');

$file = $client->files->upload(file: $fromDisk);
```